**Why collecting tool calls into a batch can stall a client**

A client that gathers several tool calls before answering any of them may be waiting for a call that the server hasn't released, because the server can withhold it until earlier ones get answers. The safe pattern is to respond to calls individually, never pausing for more to show up. The client also needs handling for all of the agent's custom tools and for any call that might ask for confirmation. These rules apply to Claude Managed Agents (beta) sessions that use async tools.